**What issuer and audience values go in my JWT verifier for Claude sign-in, and how long does the ID token live?**

For signing in with Claude, a Beta Service, `iss` is `https://identity.anthropic.com/users` and `aud` is your app's client ID. The ID token expires 10 minutes after issue: `iat` holds the issue time and `exp` the expiry time. Don't confuse that with the access token, which expires after 1 hour. `nbf` is the time before which the ID token isn't valid, and `jti` is a unique ID for the token.

The ID token is a signed JWT, so validate it before you use any of its claims. An ID token from a refresh has fewer claims than one from a sign-in.